**Claude hosted on Azure in Microsoft Foundry: so Microsoft operates the model and acts as data processor?**

No, Anthropic holds both roles. For Claude in Microsoft Foundry hosted on Azure, Anthropic operates the inference and is the data processor. Azure's part is the environment: Claude runs in the customer's Azure environment, under the authentication, billing and governance controls that the customer's teams already use. Anthropic summarized the arrangement in its general availability announcement with the heading "Run Claude in Azure, operated by Anthropic." The customer can choose where the inference is processed, including a US data zone.